An engineering manager leads a mixed team: a recent hire who gets lost in unfamiliar systems and a veteran who spends hours reading event data before starting on a bug. He wants to know whether AI debugging help serves both.

Anthropic's case study on Sentry, the software monitoring platform, says its AI debugging agent Seer did. Junior developers got support navigating complex issues that would typically require extensive system knowledge. Senior engineers got quick summaries, skipped hours of context review and went straight to validating Seer's analysis.

Indragie Karunaratne, Sentry's Senior Director of Engineering, AI/ML, gave the reason: “Seer leverages Claude’s ability to quickly and accurately extract relevant patterns out of multimodal telemetry data.” He added that developers can stay focused on using their domain context to validate the analysis rather than manually combing through events.